**Questions about the Claude for commerce merchant agent**

*What does it connect to?*
The merchant agent, one of two agents in the open-source Claude for commerce blueprint, uses a backend interface of its own to reach your analytics, catalog, inventory, pricing, and campaign systems.

*How is its work organized?*
It has five skills, one each for performance insights, inventory and operations, catalog and listings, pricing and promotions, and marketing campaigns.

*Can it analyze results?*
Yes. It explains what moved a metric, which segment was responsible, and how the business is pacing against a comparable period. The analysis delegate, which is optional, runs read-only queries limited by a time and size budget.

*What else does it produce?*
It presents a daily digest of low stock, slow movers, and order exceptions. It fixes catalog data and improves listing content from material the operator provides. Price and promotion recommendations stay inside store guardrails and come with a margin preview. Campaign drafts specify audiences, placements, and budget.

*Who makes its proposals live?*
A person does, outside the conversation. The Messages API path uses a merchant portal button, the Agent SDK console shows a confirmation prompt, and Claude Managed Agents puts an always-ask permission policy on the apply tool. Approval typed into the chat has no effect.

*What do price changes look like in an industry setting?*
In the travel example, the portal pairs an occupancy calendar with date-window rate moves, and the storefront has date-bound inventory and an itinerary component. In telecom, the portal shows plan mix, protects regulated fees, and states the lines a price move affects, while the storefront offers account context, a plan matrix, and server-authored fee disclosures.